The Runway (runway.team) connector for Claude, which lets users interact with builds and buckets in Build Distro, includes six build and bucket tools. Three of them name buckets: `create_build_bucket`, `get_build_bucket` and `get_bucket_build`. A fourth is `delete_build`. The remaining two name custom CI build downloads: `get_custom_ci_build_artifact_download` and `get_custom_ci_build_additional_file_download`.